**The encoder.py:302 row in the code-migration-kit-with-claude-code toml 0.10.2 inventory cited something that didn't exist. So its conclusion was wrong too, correct?**

Only the citation was wrong. Skeptic round 1 of the inventory audit, from the kit's Python-to-TypeScript migration of toml 0.10.2, found that the encoder.py:302 row pointed to a row in the migration's rulebook that did not exist. The row's substantive claim was that the rulebook was silent on the matter, and the audit found that claim to be true. This fits the overall result in `examples/run1-toml/audit-notes.md`: 20 of 20 rows confirmed, 0 refuted, and corrections applied to evidence quality, not to types.